**Q: What's the gcloud command to give someone the role for calling Claude on Google Cloud (Google managed), and what goes in the member field?**

This command grants Agent Platform User, a role that allows calls to Claude:

```bash
gcloud projects add-iam-policy-binding PROJECT_ID --member=PRINCIPAL --role=roles/aiplatform.user
```

Swap `PROJECT_ID` for your project ID. For `PRINCIPAL`, write `user:` and then the email address, as in `user:you@example.com`; other forms of principal exist as well. The command changes the project's IAM policy, so if you lack permission to edit that policy, have an admin run it on your behalf.